Directory provisioning in Claude for Government refuses certain changes. It will not deactivate or demote a Primary Owner, and it will not deactivate the tenant's only active tenant administrator. It can also refuse to deactivate a user whose account is not yet linked to the directory. To deactivate a Primary Owner, first change their role on the Users page, making someone else Primary Owner beforehand if they are the only one. Then have the directory send or resend the deactivation.